**System message and newest turn: substitutes for a rebuilt `system`**

A system message is a `role: "system"` entry in `messages`. On Claude models with preserved thinking, it is how code adds its own instructions without rebuilding the `system` prompt, since changing `system` invalidates existing thinking blocks under the prefix check. Code that used to regenerate `system` with the date, a mode, or instruction files should append instructions this way and state new values in the newest turn. Text that other people can edit is an exception and calls for different handling.